`resource`, a string in the `inferenceIdpOidc` object of Claude Desktop on third-party (3P) (since version 2.7032.0), sets the access-token audience of the gateway or proxy. Its value is an https URL or an AD FS relying-party identifier. Leave it unset for Entra ID. Use it only when `bearerTokenType` is `access_token` and your identity provider supports RFC 8707. After you change it, users must sign in again.